Three saved versions of one family's portfolio sit in a senior advisor's analytics library, one of them from before this review period. He wonders which one the risk figures will be based on. Under the portfolio-rebalance-review skill in Anthropic's Claude for Financial Advisors plugin, he decides. With several plausible candidates, or one predating the review period, Claude is told to show each by name and date and ask whether to analyze one, save a new one or skip the analytics. The question ends: "…, save today's holdings to your [platform] library as "[name]" (I can't delete it afterwards, and picking this is your OK to save it), or leave the analytics out of this review?" Picking the save is the agreement, so he isn't asked again. With exactly one current match, Claude says which it is using and carries on without a question.